**The `[Anthropic telemetry]` log label in Claude Code**

`[Anthropic telemetry]` became the label for Anthropic telemetry export failures in Claude Code 2.1.248, released August 27, 2026. These failures were logged at debug level under the new label, replacing `[3P telemetry] OTEL diag error`. The purpose was to keep them from being mistaken for a failure of the user's own OTel (OpenTelemetry) collector.